On her first morning with Claude Desktop, a procurement specialist searches for a way to register a Claude account and choose a password. In Claude for Government there is nothing to register: the agency sets up Claude Desktop, and she signs in with her work account. No separate Claude account is needed.

1. Open Claude and select **Sign in with your organization**. Claude shows a pairing code and opens the browser.
2. In the browser, enter the work email, select **Continue**, and sign in the usual way at the agency.
3. Read the system-use notification and acknowledge it.
4. Check that the code in the browser matches the one in Claude, then select **Approve**.

Back in Claude, if it asks her to confirm the account, she checks that the email address is hers and selects **Continue**.